`blockedMarketplaces` is a managed-only Claude Code setting that blocks plugin marketplace sources for an organization. Claude Code consults the blocklist when a marketplace is added and on plugin install, update, refresh and auto-update. The value is an array of marketplace source objects in the same forms that `strictKnownMarketplaces`, the marketplace allowlist setting, accepts. It is unset by default, so nothing is blocked. This example blocks one GitHub repository:

```json
{
  "blockedMarketplaces": [
    { "source": "github", "repo": "untrusted/plugins" }
  ]
}
```